**We run Nextflow on an HPC cluster. What container setup does Anthropic's nextflow-development skill describe for that?**

Singularity. The installation guide of the nextflow-development skill, in Anthropic's bio-research plugin, has a part titled "Singularity setup (HPC)" for high-performance computing systems, separate from its Docker setup. It offers two ways to install Singularity:

```bash
# Ubuntu/Debian
sudo apt-get install singularity-container

# Or via conda
conda install -c conda-forge singularity
```

The package names differ between the two routes. On Ubuntu or Debian the apt package is `singularity-container`, while through conda the package is `singularity`, taken from the `conda-forge` channel.